**`CONNECT tunnel failed, response 403` and `net::ERR_TUNNEL_CONNECTION_FAILED`**

`CONNECT tunnel failed, response 403` from `curl` and `net::ERR_TUNNEL_CONNECTION_FAILED` from Chrome are connection errors that you can fix in an Anthropic-hosted Claude Code cloud session, where outbound internet traffic passes through an HTTP/HTTPS security proxy. For either message, the step is the same: check that the network access configured for the session's cloud environment allows the host you were trying to reach.